The Configuration Interaction Audit is stage 3 of the attack-surface-analysis skill in the Claude Security plugin for Claude Code. It looks for runtime option combinations that silently disable security features, and it ranks the fixes it proposes for an inconsistent combination. The first choice is to reject the combination at configuration load with a clear error. The second is to fix normalization ordering so that a security option cannot be silently rewritten. The third is to make the dependency explicit, so that enabling one option requires the other, with a logged notice.